**Before a new customer's first request under EFS**

You're about to begin serving a customer with Enterprise Frontier Safeguards (EFS), and your product lets that customer ask Claude for anything and receive open-ended results. That customer, like every other one in the offering, must be eligible for EFS when this service first starts. An identical condition covers eligibility for zero data retention (ZDR, on certain models). Claude Platform applies the requirement to promptable offerings, since their customers decide what Claude is used for.